**How to alert on accepted risks and Failed attestations in Security posture**

These steps assume that your security information and event management (SIEM) system already stores Security posture activities from the Claude Platform Compliance API Activity Feed. The queries are in no particular query language, so translate them into your SIEM's syntax.

1. Add a rule for accepted risk. It fires when someone accepts the risk of not meeting a security control, which lets a second person review that decision.

```sql
type == "org_security_control_attestation_updated"
AND status == "accepted_risk"
AND actor.type != "system_actor"
```

2. Add a rule for controls attested as Failed, so that someone follows up on the control.

```sql
type == "org_security_control_attestation_updated"
AND status == "control_failed"
AND actor.type != "system_actor"
```

3. Keep the `system_actor` exclusion in both. An automatic change, such as an attestation that ended (`lapsed`), retains the attestation's `status`. Without the last line, that activity would look like a person accepting a risk or attesting to a failure when nobody did.

4. Add the time range, which the queries above leave out. Run each rule over the time since its last completed run, and select activities by the moment you stored them. That timestamp, named `stored_at` in the sample rules, is one you record yourself, since it is not an Activity Feed field. Avoid `created_at` for this range, because activities can arrive late.